For every acquisition target, a deal analyst does three chores by hand: pulling peer multiples, running the leverage model, and digging through old deal memos. Claude's Databricks connectors cover each one, and Claude might chain them for a new deal valuation.

First, Claude might use Genie, which converts plain English into SQL, to query market comparables for similar-sized companies in the target's sector. Next it might call a Unity Catalog function, custom Python or SQL code written by the organization. In Claude Academy's example firm, that function is `estimate_debt_capacity()`, which models leverage scenarios and stress-tests covenant compliance. Then Claude might run AI Search (formerly Vector Search), which matches by meaning, over the due diligence index to find value creation playbooks and precedent transactions. The three Databricks servers are added to Claude as separate connectors.